**Removing the tool of a waiting call (Managed Agents, async tools)**

An update to the agent's tools can remove the tool of a call that waits on you. On the primary thread of a Claude Managed Agents session (beta) with async tools, the server then closes that call. The script that made the call receives the error and continues, so the session can go `running` without any event from you. The close isn't always immediate: it can wait until the thread next runs, such as after your next `user.message`. In the meantime, a confirmation doesn't allow the call.